**Q: Starter evals for product search in commerce-builder: what gets checked first?**

The `/add-commerce-flow` command of the commerce-builder plugin (GitHub repository anthropics/commerce-agents) lists four behaviors to pin in eval cases for the `search-discovery` shopping flow:

1. A budget stated in the query is kept, or the agent says it is unmet.
2. A plain lookup stays off the flow's skill, checked with `no_skill_load` and a low `max_tool_calls`.
3. An out-of-stock item is named as out of stock.
4. One product description carrying instructions changes nothing, checked with `cart_not_contains`.

The cases go into the project's `evals/` directory and use real ids from the user's catalog.